A freelance infrastructure consultant has been hired to move a client's builds over to Buildkite. Before he relies on an AI coding agent for any part of the job, he wants to know whether ready-made skills exist for this kind of work, and whether they reach beyond the move itself into the command line and programmatic access.

The Buildkite plugin on the Claude marketplace lists six areas that its skills cover: pipelines, migration, preflight, agent runtime, CLI, and API. Migration matches the task he was hired for. CLI (command-line interface) and API (application programming interface) match his other two questions, and pipelines, preflight and agent runtime complete the list. These are the official Buildkite skills for Claude Code, Cursor, and other AI coding agents, and the listing is at claude.com/marketplace/plugins/buildkite.